`spy` is the Spy Brands command group of the QuickDesign CLI (`@quickdesign/cli`), which queries a competitor ad library. `brands [--search] [--limit]` lists or searches brands, and `search <query>` is an alias for brand search. `brand <brandId>` fetches one brand, while `brand-ads <brandId> [--status] [--sort] [--limit]` lists that brand's ads. `best-ads [--limit] [--category-id] [--status]` returns top ads across brands. Two feeds complete the group: `trending`, and `for-you`, which is personalized and requires authentication.

```bash
quickdesign spy brands --search "Kizik" --human
```